**Frontmatter edits that keep failing in auto mode**

With Claude Code running in auto mode, Claude's attempt to change the frontmatter (the metadata at the head of a file) of a protected file can fail. Repeated failures are the cue to take over and make the frontmatter change by hand. The error that identifies this case is `This edit changes the frontmatter of a protected file`.